A new Claude Code session is the step needed after adding a resource to an MCP server that runs on your own computer. Claude Code launches a local MCP server with each session, so the fresh session starts the server with the added function. The step is different for an MCP server that runs somewhere else: there, deploy the new code. After either one, type `@` to find the resource.